**Specification: a completion detector for Claude Managed Agents workflow sessions (Python SDK, beta)**

*Scope.* A dynamic workflow run is a job that an agent starts inside its session to handle work with many pieces. This component decides when the client may stop reading the session's event stream.

*Requirements.*

1. The stream MUST be open before the `user.message` with the task text is sent.
2. A run's ID MUST be added to a set at `workflow_run.created` and removed at `workflow_run.status_ended`. A `workflow_run.error` MUST NOT remove it, because that event is not the end of the run.
3. An empty set alone MUST NOT end the loop. After a run ends, the agent takes a turn on the run's ending notice and may start another run in that turn. The notice never appears as an event, although the turn's events do.
4. The loop MUST exit at the first `session.status_idle` with `stop_reason` `end_turn` that finds the set empty. The session holds back such an idle until the agent has read the notice. An idle caused by the client's own request, such as an interrupt, doesn't qualify.
5. The only other exit is `session.status_terminated`. Runs ended by archiving or terminating the session get no notice and no agent turn, so this event arrives instead.

*Core logic* (`session` exists, `task` is the request text, tool calls and interrupts are omitted):

```python
open_runs: set[str] = set()
with client.beta.sessions.events.stream(session.id) as stream:
    client.beta.sessions.events.send(
        session.id,
        events=[{"type": "user.message", "content": [{"type": "text", "text": task}]}],
    )
    for event in stream:
        match event.type:
            case "workflow_run.created":
                open_runs.add(event.workflow_run_id)
            case "workflow_run.status_ended":
                open_runs.discard(event.workflow_run_id)
            case "session.status_idle":
                if not open_runs and event.stop_reason.type == "end_turn":
                    break
            case "session.status_terminated":
                break
```

The SDK sets the `managed-agents-2026-04-01` beta header on these calls automatically.